Inclusion proofs from Anthropic's Access Transparency transparency log (beta) speak only for events that the organization was served. Such a proof shows that one event is at its position under a signed checkpoint, but it does not by itself prove that the Compliance API's Activity Feed listed every leaf, or committed event, in the log. The log's entry bundles contain every leaf, so reading them gives the complete set of committed events directly.